Pub-quiz players get restless when an AI host pauses before ruling on an answer. The quiz app runs on Claude Fable 5.2, reaches it through the Claude API in some regions and Google Cloud in others, and its developer has been trimming prompts to shave off delay.

Claude Fable 5.2 supports fast mode, which a Messages API request turns on with `speed: "fast"`. The same setting applies on three platforms: the Claude API, Claude Models on Google Cloud (Anthropic managed), and Claude Models on Google Cloud (Google managed). One request setting therefore covers this app's deployments.

Pricing needs a separate look. On the Claude API, fast mode for Claude Fable 5.2 costs $16 USD per million input tokens and $80 USD per million output tokens. On the Google managed option, Google Cloud sets the prices, so the Claude API figures shouldn't be assumed there.